The check that the Claude API runs on `input_examples`, the optional example inputs on a tool definition, has gaps. An example that violates the tool's `input_schema` usually produces a 400 error. In some cases the API skips the check, one being a schema that contains a `pattern`, and the invalid example then reaches Claude. A successful response is therefore not evidence that the examples are valid, and developers should validate each one against the `input_schema` themselves.